**I piped my `wag` credential into the `ant` CLI through stdin. There was no error, but the scope is missing. What happened?**

Some `ant` releases silently drop `scope` when it arrives through standard input. When you create a `wag` credential for workload authorization grants, the by-request Claude Managed Agents beta on the Claude API that lets an agent call an OAuth-protected MCP server as itself, pass the `auth` object with the `--auth` flag:

```bash
ant beta:vaults:credentials create \
  --vault-id vlt_011CZkZDLs7fYzm1hXNPeRjv \
  --display-name Tickets \
  --auth '{type: wag, mcp_server_url: "https://mcp.example.com/mcp", scope: "tickets:read"}'
```

Swap in your own vault ID, MCP server URL and scopes. Because `scope` is immutable, you can't add it to the credential you already made, so replace that credential.